Plugins and scheduled recurring tasks are two ways to extend Claude Cowork, the feature in which Claude works through the steps toward an outcome that the user describes. Installing a plugin adds skills and connectors for the user's role. Scheduling a recurring task makes that task run on a cadence. Both are next steps after a first session in the legacy Cowork setup, where the message box shows **Chat** and **Cowork** as separate options.